`populateFilter(selectId, data, field)` fills a dropdown in the build-dashboard skill, part of the data plugin in Anthropic's anthropics/knowledge-work-plugins repository. It gathers the sorted unique values of `field`, leaves the existing "All" option in place, and appends one option per value. The dropdown itself is a `<select>` inside a `filter-group` div, starting with an `all` option and calling `dashboard.applyFilters()` on change.

```html
<div class="filter-group">
    <label for="filter-region">Region</label>
    <select id="filter-region" onchange="dashboard.applyFilters()">
        <option value="all">All Regions</option>
    </select>
</div>
```

```javascript
function populateFilter(selectId, data, field) {
    const select = document.getElementById(selectId);
    const values = [...new Set(data.map(d => d[field]))].sort();

    // Keep the "All" option, add unique values
    values.forEach(val => {
        const option = document.createElement('option');
        option.value = val;
        option.textContent = val;
        select.appendChild(option);
    });
}
```